Samuel's server for a bike rental company reports failures as a bare text string, and it crashes outright when incoming data is so garbled that it cannot tell which call to answer.

The Model Context Protocol (MCP), specification version 2026-07-28, defines an error response for operations that fail:

```typescript
{
  jsonrpc: "2.0";
  id?: string | number;
  error: {
    code: number;
    message: string;
    data?: unknown;
  }
}
```

The `error` field is required and MUST hold a `code` and a `message`, and the code MUST be an integer. A `data` member MAY carry additional information of any type, such as nested errors.

The response MUST include the same ID as its request. The exception covers Samuel's crash: when the ID could not be read because the request was malformed, the error response can go out without it.